**`grading.json` in Agent Skill evals**

`grading.json` holds the assertion results of one Agent Skill eval run. Its `assertion_results` array has one entry per assertion, with `text`, `passed` (true or false) and `evidence`. Its `summary` object has `passed`, `failed`, `total` and `pass_rate`.

```json
{
  "assertion_results": [
    {
      "text": "The output includes a bar chart image file",
      "passed": true,
      "evidence": "Found chart.png (45KB) in outputs directory"
    },
    {
      "text": "The chart shows exactly 3 months",
      "passed": true,
      "evidence": "Chart displays bars for March, July, and November"
    },
    {
      "text": "Both axes are labeled",
      "passed": false,
      "evidence": "Y-axis is labeled 'Revenue ($)' but X-axis has no label"
    },
    {
      "text": "The chart title or caption mentions revenue",
      "passed": true,
      "evidence": "Chart title reads 'Top 3 Months by Revenue'"
    }
  ],
  "summary": {
    "passed": 3,
    "failed": 1,
    "total": 4,
    "pass_rate": 0.75
  }
}
```

An assertion is a verifiable statement about the skill's output.